**We run three MCP servers: a hosted one on streamable HTTP, an internal one, and a legacy one stuck on SSE. Which of them work with Claude Managed Agents?**

All three have a route. Claude Managed Agents (beta) connects to remote MCP (Model Context Protocol) servers that expose an HTTP endpoint, which covers your hosted server. Private servers, like your internal one, are reached through MCP tunnels.

Transport is a separate matter. A server should support MCP's streamable HTTP transport, as your hosted one does. The SSE transport is deprecated, but a server that supports only SSE still works through an automatic fallback, so the legacy server remains usable.